**Filling in a table that maps API paths to data handling status. What goes in the row for Claude strict tool use?**

The path is `/v1/messages`, the Messages API. That is the endpoint to which the data handling terms for strict tool use (`strict: true` on a tool definition) apply. In the zero data retention column, write eligible but qualified: restrictions apply to Covered Models, prompts and Claude's outputs are not stored, and only the JSON schema is cached, for up to 24 hours since last use. In the HIPAA column, write eligible, with the condition that protected health information (PHI) must not be included in JSON schema definitions.